**Exception classes are tied to the cause of the error, right? So `except anthropic.RateLimitError` should behave the same whether I stream from the Claude API or not.**

Not once the stream is running. `anthropic.RateLimitError` corresponds to an HTTP status (429), and `anthropic.EnforcedSpendLimitReachedError` corresponds to one error code. A failure after streaming has begun arrives as an error event inside the stream, and the resulting error has either the stream's 200 as its status or no status at all. Neither of those two branches catches it.

The Python SDK raises every such event as `anthropic.APIStatusError`. To distinguish causes, read `e.type`, which contains one of the same error types that are documented for HTTP errors. With the latest SDK version:

```python
except anthropic.APIStatusError as e:
    if e.type == "overloaded_error":
        print("Overloaded:", e.api_message)
    else:
        raise
```